**Claude can write validation code on the fly. Why bother shipping a script inside my Agent Skill?**

Token efficiency is a major reason. When Claude runs a script bundled in a Skill, such as `validate_form.py`, it executes the file through bash, and the code inside never loads into the context window. Tokens are spent only on what the script prints, which might be "Validation passed" or a specific error message. That makes a bundled script far more efficient than having Claude generate equivalent code partway through the task. Scripts also provide deterministic operations, which is why code is the content type in a Skill that suits reliability.